The Enterprise AI Transformation Guide for Life Sciences, published by Anthropic, says AI adoption in the sector starts with pilots that align with two things: business objectives and scientific priorities. According to the guide, the goal of choosing such pilots is to find where AI delivers the most value while keeping risk to patient safety and compliance low. This guidance appears in Step 2, "Launch a pilot."